Dmitri, an API standards lead at an insurer, is considering the MuleSoft plugin for Claude. He wants to know which of its tools deal with rules for services before he writes an internal guide.

The MuleSoft listing in the Claude marketplace names the tools of the MuleSoft MCP (Model Context Protocol) server, and eight of them have "policy" or "control" in their names:

```
apply_policy_to_instance
check_policy_conformance
create_automated_policy_strategy
delete_automated_policy_strategy
fetch_automated_policy_template
check_control_scope_targets
create_control
fetch_control_ruleset
```

Five names refer to policies and three refer to controls. Their verbs are apply, check, create, delete and fetch. The listing gives these as names only, without parameters, so Dmitri's guide can record the exact identifiers. The listing separately says the server's Govern feature applies and enforces policies across the full landscape.